**Paying less for re-sent thinking in Claude conversations**

*Does caching cover old reasoning too, or just messages? And can I adjust thinking options between turns without consequence?*

Prompt caching covers both. On the Claude API, thinking blocks that stay in the context from earlier turns are billed as input, and caching bills those earlier turns, thinking included, at the cache read rate. That rate differs by model, so use the figure for the model you call rather than assuming one discount.

Changing options mid-conversation does have a consequence. The thinking settings need to stay the same for the cache to keep matching. Settle on them when the conversation starts and hold them steady across turns to keep getting the cache read rate.